**Q: The assistant's turn paused, and that felt like a handy moment to slip in a new tool definition. Is that allowed?**

No. On the Claude API, a tool change cannot come directly after a paused assistant turn. The `inline-tools-2026-09-15` beta lets you define tools by value in an appended `role: "system"` message, but it does not relax where such messages may go: the placement rules match those of `mid-conversation-tool-changes-2026-07-01`. The restriction applies to tool changes in general, so it covers a `tool_addition` block (by value or by reference) and a `tool_removal` block alike. Have your harness hold the change and append it at a point that does not directly follow the paused turn.